A student building a club-events tool already has a Zoom access token. She wants one small helper that picks the right address automatically and tells her clearly when a call fails.

The Node.js `getZoomClient` example in the API Architecture reference of the Zoom Plugin, a partner-built Claude plugin in Anthropic's knowledge-work-plugins repository, does both. It reads `api_url`, the token response field that indicates the user's data region, and falls back to the global address when the field is missing:

```javascript
const baseUrl = tokenData.api_url
  ? `${tokenData.api_url}/v2`
  : 'https://api.zoom.us/v2';
```

Its `request` method sends the token in an `Authorization: Bearer` header with `Content-Type: application/json` and passes any body through `JSON.stringify`. When a response is not OK, it throws an error containing the HTTP status and the response's `message`:

```javascript
if (!res.ok) {
  const err = await res.json();
  throw new Error(`Zoom API ${res.status}: ${err.message}`);
}
```